A developer maintains a spend-forecasting tool for teams that use several Claude models. Her formula prices reused prompt text at one tenth of the input rate everywhere, and forecasts for some models keep coming out too high.

The price of a prompt cache read, which is input served from Claude's prompt cache, depends on the model. As a share of the base input price, the rates are:

- 2.5% on Claude Fable 5.2, Claude Mythos 5.2, Claude Fable 5.1 and Claude Mythos 5.1
- 5% on Claude Opus 5.6, Claude Opus 5.5, Claude Sonnet 5.6 and Claude Sonnet 5.5
- 10% on other models

Her tool needs a rate per model. Claude Mythos 5.2 has an $8 per million token input price, so its reads cost $0.20 per million tokens, a quarter of the $0.80 that her flat formula predicted.